**Q: I'm new to this. When I ask the road trip planner demo for a trip, what is it doing behind the scenes, and how does the page know it's "thinking..." before any text shows up?**

According to the README of the quickstart (`managed-agents/roadtrip-planner` in anthropics/claude-quickstarts), the planner agent, configured on `claude-sonnet-5`, first resolves the parks through `/parks?q=...` and then plans from what the APIs return. It budgets itself to five `curl` calls per question in its sandbox. Each call goes to an allowed host and is authenticated with a key the agent cannot read.

The "thinking..." status comes from the `agent.thinking` preview, an early signal on the session's event stream that fires when the model starts reasoning. The buffered thinking event only lands when thinking ends.